**`claude -p` jobs exiting with `Not logged in`**

`claude -p` jobs can exit with `Not logged in · Please run /login` when someone signs in again to the same claude.ai account and organization. Before v2.1.318, Claude Code removed the stored login during that sign-in, before saving the new one. The fix is to update Claude Code where that sign-in runs.